# How to add and manage MCP servers in the Claude Code VS Code extension

Model Context Protocol (MCP) servers connect Claude to other services, giving it access to external tools, databases, and APIs. In the Claude Code VS Code extension you handle them in a dialog opened from the prompt box, the field at the bottom of the chat panel.

## Add a server

1. Type the command in the prompt box:

   ```text
   /mcp
   ```

2. Click **Add server** in the dialog and give the server a name.
3. Pick the transport that matches what you have:

   | You have | Transport | Enter |
   | :- | :- | :- |
   | A local command | stdio | The command |
   | A URL | HTTP | The URL |

4. Choose a scope, then click **Add server** at the bottom of the form.
5. Verify in a new conversation: start one, type `/mcp` again, and look for **Connected** on the server.

## Manage a server later

The same dialog lets you sign in to a server, reconnect it, or turn it off. It can also remove a server, when that server is saved at local, user, or project scope.

## Servers already configured for VS Code

You may have servers defined in `.vscode/mcp.json` or in the `mcp.json` file of your VS Code profile. For Claude to use them, add each one through the `/mcp` dialog as well, following the steps above.